A startup founder has engineers on Amazon Bedrock, a data team on Google Cloud, and marketers who chat in the Claude apps. He wants one model family that all three groups can use without joining a special access program.

The Claude Fable models fit. Claude Fable 5.2, Claude Fable 5.1, and Claude Fable 5 are generally available, and each is offered in the Claude applications, Claude Platform, Amazon Bedrock, Google Cloud Agent Platform, and Microsoft Foundry.

All three are also Covered Models, meaning that Anthropic has designated them for additional safeguards because of their capabilities. The Covered Model policies, including retention of prompts and completions for at least 30 days by default, apply in each of those places. The Claude Mythos models (5.2, 5.1, and 5) would not meet his requirement, because only approved partners can access them.